**How the `/build-zoom-bot` workflow proceeds, step by step**

`/build-zoom-bot` is a slash workflow for building a Zoom meeting bot, a recorder, or a real-time media workflow. It belongs to the partner-built Zoom plugin for Claude in Anthropic's `anthropics/knowledge-work-plugins` repository on GitHub, and like the plugin's other slash workflows it is implemented as a skill, a file of instructions for Claude. Its instructions have four steps.

**Step 1: settle the bot's job.** Claude is told to clarify which of five things the bot needs to do: join, observe, transcribe, summarize, or act. This question comes before any Zoom technology is chosen.

**Step 2: take the core path.** The work is routed to Zoom's Meeting SDK and RTMS, the two components that the skill treats as the core implementation path for a bot.

**Step 3: extend when needed.** Two further components are added if the project calls for them. The REST API covers meeting and resource management, and Webhooks cover asynchronous events.

**Step 4: surface constraints.** The final instruction reads: "Call out environment and lifecycle constraints early." Although it is listed last, the word "early" means that these constraints should reach the developer near the start of the design conversation.

A developer can prepare for the workflow by deciding in advance which of the five jobs apply, and whether the project has to manage meetings or respond to asynchronous events.